A wrong password, a meeting that has not started and bad join parameters each get their own branch when joining an embedded Zoom meeting fails. Everything else is logged through `error.message` in a default branch. In the Component View skill of the Zoom plugin, the error code in `error.reason` from `client.join()` is matched against `WRONG_MEETING_PASSWORD`, `MEETING_NOT_START` and `INVALID_PARAMETERS` respectively.

```javascript
try {
  await client.join({
    // ... options
  });
} catch (error) {
  switch (error.reason) {
    case 'WRONG_MEETING_PASSWORD':
      console.error('Incorrect password');
      break;
    case 'MEETING_NOT_START':
      console.error('Meeting has not started');
      break;
    case 'INVALID_PARAMETERS':
      console.error('Invalid join parameters');
      break;
    default:
      console.error('Join failed:', error.message);
  }
}
```